**Q: I use Claude in Chrome on the same website every day, and approving each step is getting old. Can I give it standing permission there, and is there a catch?**

Yes. When the permission prompt appears, choose "Always allow actions on this site." That grants ongoing permission for the website, so Claude in Chrome can take multiple actions without asking each time.

The catch is that Claude may take unintended actions across the website once it has this permission, so use it only for sites you completely trust. Claude still asks for explicit approval before downloading a file, entering potentially sensitive information into a page, or granting authorizations. You can revoke the permission later on the Permissions page in the extension settings.